**Q: Am I right that in the Archil EDGAR demo the agent's config and its system prompt sit in one Markdown file?**

Yes. In the Archil EDGAR demo from anthropics/claude-quickstarts, the agent is defined in `agents/edgar-analyst.md`. Its frontmatter is the configuration, and its prose is the system prompt, which describes the EDGAR tables. The self-hosted environment is defined separately in `environments/self-hosted.yaml`. The `ant apply` command of the `ant` CLI reads both files, shows the plan, and creates the agent and the environment once you approve.

The agent pins its tools like this:

```yaml
tools: [{type: agent_toolset_20260401}]
```

That toolset is the one served by `ant beta:worker run`, the command that runs inside each Archil sandbox for a claimed session.